A city library's reference chatbot sends a long, cached block of local history notes with every question. Farah is estimating what a backup model for declined questions will cost, and her spreadsheet assumes that the backup reuses the cached notes.

That assumption needs correcting. When an app retries a refused Claude request (one that returned `stop_reason: "refusal"`) on a different model, the prompt cache starts cold. The retry writes the prompt to the second model's cache, and that write has a cost.

Fallback credit is the way to avoid it. On models that return a token, the app redeems fallback credit and avoids the cost of the cache write. This applies only to models that return a token, so Farah keeps the cache write in her estimate for a retry where no token is available.